When a customer praises one thing and criticizes another in the same review, business owners tend to respond to the praise alone, and readers take that as dodging the complaint. The correction is to give an honest answer to the compliment and to the criticism alike. Claude is given this instruction for mixed reviews by the response-patterns reference of the review-reputation skill, which is part of Anthropic's Small Business plugin.